# Design Note: Two Help Features for a Travel Company

**Goal.** Add two features that use Claude through the Claude API: a help box on the baggage page, and a trip chat that handles anything to do with a trip.

**Retrieval.** Both features use retrieval-augmented generation (RAG), in which only the help articles that match a question are retrieved and Claude answers from them. Sending the full article collection with every question was ruled out, since it makes each request slow and expensive.

**Who starts the search.** The decision is made per feature, by asking whether one search can find everything that the feature's questions need.

- *Baggage help box.* A question such as "Can I bring a second carry-on?" stays on one topic, so one search is enough. The app searches first and calls Claude once, which is the faster route.
- *Trip chat.* "My flight was canceled. Can I get a refund, and does my hotel booking change too?" spans refunds and hotel bookings. One search might miss part of it, so Claude gets a tool that searches the help articles. Answers cover the whole question, at the price of extra requests and a longer wait.

**Division of work in the trip chat.** Claude decides when a search is needed and writes the search terms. The app executes every search.

**Sequence for one search.**

1. Claude calls the search tool.
2. The app searches the help articles.
3. The app adds another user message with a `tool_result`, the block that returns a tool's output. It contains one `search_result` block for each article found.
4. The app sends the conversation to Claude again.

**Constraint.** The `tool_result` may contain only the `search_result` blocks. Text or any other content can't be placed alongside them.